**Finding and archiving threads in a Claude API beta session**

To see which threads a session contains, a Claude API beta client requests `GET /v1/sessions/{session_id}/threads`. Fetching a single thread means adding its ID, as in `GET /v1/sessions/{session_id}/threads/{thread_id}`. A thread is archived by switching the method to `POST` and extending the path: `POST /v1/sessions/{session_id}/threads/{thread_id}/archive`. These three calls appear in Anthropic's beta reference as List Session Threads, Get Session Thread and Archive Session Thread.